Strict camera/mic permission and consent handling is what the Zoom Plugin, a partner-built Claude plugin for Zoom integrations, calls for in one of its four React Native scenarios for the Zoom Video SDK. The same scenario has people joining secured sessions from mobile clients. In the plugin's Video SDK skill, this case appears under the heading "Telehealth/support app".